**Q: If a token has the `org:admin` scope, can't it perform any admin action in the organization, whatever role its service account holds?**

No. The Anthropic Terraform provider's description of `organization_role`, an attribute of the `anthropic_service_accounts` data source, states: "A token with `org:admin` scope can do only what the service account's roles allow." The scope therefore does not extend a token beyond the roles of its service account. The same description adds that rules granting `org:admin` are managed in the Console.

To see the org-level role of a service account, read `organization_role` on its entry in the data source's `items` list. The attribute is a read-only String, and its available values are "admin" and "developer".